A platform engineer named Tobias notices that one model has vanished from Claude Code on his laptop. He searches his settings files for an `availableModels` list, the setting that restricts which named models a user can switch to, and finds nothing. He wonders which file he overlooked.

No file is responsible. His company is on a Claude Enterprise plan, and an admin disabled the model in the claude.ai admin console. Claude Code v2.1.187 or later receives these organization model restrictions along with the account's entitlements at the moment it authenticates. That delivery path is separate from any `availableModels` list in settings.

The server makes its own check as well: when a session is created, it enforces the same restriction independently of the client. Editing his settings won't bring the model back for Tobias, since the block comes from the admin console, where an organization admin controls it.